An IT lead at a software company runs sign-in and the directory, so approving which tools Claude can reach feels like her job. Then a team asks for Claude to change data in one of its systems, and she wonders whether her signature is enough.

Claude Academy's example company, Pluto, shows one way to split the Claude Enterprise Access decision (surfaces and connectors). Pluto's IT lead owns Access, being the same person who owns the directory and sign-in. Any connector grant that writes also needs sign-off from the risk lead for Payments & Trust, because a write-capable connector adds data risk.

She can borrow the pattern: keep Access herself, and have whoever answers for data risk co-sign write grants, showing that person the workflow behind each one. Pluto's arrangement is an illustration, not a requirement.